# Questions and Answers for Owners Using report-builder

These answers describe the report-builder skill in Anthropic's Small Business plugin, which instructs Claude in turning a plain-English request into a recurring report.

**Can a report include data from outside the accounting ledger?**
Yes. The skill draws deals, stages, owners, close dates and pipeline value from HubSpot. Settlements, fees, refunds and transaction detail come from PayPal, Square and Stripe. Shopify contributes orders, SKU-level revenue (revenue per stock-keeping unit) and fulfillment status, while Ramp and Expensify contribute card spend and expense detail.

**How does the skill use Ramp and Expensify?**
Both are read sources within this skill, and Expensify is read-only search.

**What happens when a report runs partway through a month?**
A partial current month compared with a full prior month always looks like a collapse. The skill therefore has Claude check period boundaries before showing results, and then either compare like-for-like or label the partial period explicitly.

**One location sold nothing this period. Will it be dropped?**
It should not be. The instructions call for a group with no sales to appear with a zero, because a vanished row reads as a data problem.

**What if the location rows don't add up to the overall figure?**
Claude is told to state the mismatch openly. The skill prefers that to publishing a number that can't be defended.

**Could a sale be counted twice across Shopify and Stripe?**
The skill checks for this, since a Shopify order and its Stripe settlement are a single sale. With both connected, one is chosen as the revenue source and the report notes which.